To give Claude in Cowork sales workflows such as account research, call prep and prospecting built on Common Room data, a user starts with the data connection. Common Room's MCP server must be connected and authenticated in Cowork settings, since it is the primary data source for everything the plugin does. A calendar MCP server can be added next, though that step may be skipped. The last step is installing the partner-built Common Room plugin from the `anthropics/knowledge-work-plugins` repository, after which every skill and command can be used right away.